**Q: Our organization's days remaining figure in Claude for Government doesn't seem to match what we spent ourselves. We share a billing account with other organizations, if that matters. What's being counted?**

The shared billing account does matter. Claude for Government release 2026.12.16.1 changed the credit burndown and the days remaining on an organization's **Analytics** page to count the spend of all active organizations on that organization's billing account. Both figures therefore reflect more than your own organization's spend when other active organizations use the same billing account. Read them as a picture of the account's spend, even though they appear on one organization's Analytics page.